Scenario Analysis, in the report assembled by the initiating-coverage skill of Anthropic's anthropics/financial-services repository, has four pieces: a Bull Case of 500-700 words, a Base Case of 300-500 words, a Bear Case of 500-700 words and a Scenario Comparison of 200-300 words. Specific parameters are mandatory for each case. These are a probability, key assumptions, a rationale, and per-share values for the DCF (discounted cash flow), trading comps (comparable companies) and target.